The display value for thinking decides whether Claude Sonnet 5.6 shows its longer progress updates, the notes it writes between tool calls, on the Claude API. By default, any update that runs past a sentence or two is hidden, and its `thinking` block comes back empty. Setting the display value to show updates makes that text appear. Developers moving to Claude Sonnet 5.6 from another model should plan for this default before they switch.